"Brings Fixed Income back inside its band" is the kind of entry that describes the effect of a trade without arguing for it. Claude for Financial Advisors asks for exactly that in the `What it addresses` column, which must never give a reason for making the trade. The column sits beside Account, Trade (Buy or Sell), Security, Shares/$ and Est. Tax Impact, with totals covering estimated realized gains/losses, transaction costs and drift before and after. Together these form the draft rebalance plan table of the portfolio-rebalance-review skill.